Whenever an agent run ends in an error, Viktor's TypeScript script crashes before reaching its rollback code, which is exactly when he needs that code.

In the TypeScript Claude Agent SDK, a single-shot `query()` throws after yielding an error result. The loop that collects file checkpoints (UUIDs of prompts that start a turn, used to restore files) therefore belongs in `try`/`catch`:

```typescript
try {
  for await (const message of response) {
    if (message.type === "user" && message.uuid && !checkpointId) {
      checkpointId = message.uuid;
    }
    if ("session_id" in message && !sessionId) {
      sessionId = message.session_id;
    }
  }
} catch (error) {
  console.error(`Session ended with an error: ${error}`);
}
```

Here `response` is the object returned by `query()` with checkpointing enabled. If the failure was an error result, the loop already captured the session ID and checkpoint, so he can resume the session and call `rewindFiles()`. Connection or process failures yield no result message. His later rewind is guarded with `if (checkpointId && sessionId)`.